**Q: I'm new to this. What kinds of work can I actually hand to Claude through Claude Code Action? Is it only a review bot?**

Reviewing is one of several jobs. Claude Code Action, which brings Claude Code to GitHub pull requests (PRs) and issues, lets Claude answer questions by analyzing code and explaining it. Claude can also implement code changes when asked, and the documentation sizes these as "simple to moderate". For code review, Claude analyzes the changes in a PR and gives detailed feedback. In practice you could ask what a piece of code does, request a modest change to it, or ask for feedback on a teammate's PR, all with the same action.